# Decision guide: which Claude Code plugin directory variable do you need?

Four environment variables have similar names and do different jobs.

**To move where Claude Code stores plugins,** use `CLAUDE_CODE_PLUGIN_CACHE_DIR`. It replaces the plugins root, `~/.claude/plugins` by default. Give it the parent directory rather than a cache folder, because marketplaces and the plugin cache are kept in subdirectories of that path.

**To ship plugins inside a container image,** use `CLAUDE_CODE_PLUGIN_SEED_DIR`. It takes one or more read-only directories that are already populated. Claude Code registers their marketplaces at startup and uses the pre-cached plugins without cloning again.

**To load particular plugin directories for the session,** use `CLAUDE_CODE_PLUGIN_DIRS` (v2.1.280 or later). Each entry loads the way a `--plugin-dir` flag would load it. Claude Code skips relative paths, so write an absolute path or one starting with `~`.

Both list-valued variables, the seed directories and the session directories, separate paths with `:` on Unix and `;` on Windows.

**To control whether a mod reloads when its code changes,** use `CLAUDE_CODE_PLUGIN_DIR_WATCH` (v2.1.287 or later). The outcome depends on where the mod lives:

| Value | Mod in a skills directory | Mod in a `--plugin-dir` directory |
|---|---|---|
| Unset | Reloads in sessions that take more than one prompt, non-interactive included | Reloads only in interactive terminal sessions |
| `1` | Same as unset | Reloads as skills-directory mods do |
| `0` | Does not reload | Does not reload |

A PowerShell example with two session directories:

```powershell
$env:CLAUDE_CODE_PLUGIN_DIRS = "C:\plugins\lint;C:\plugins\docs"
claude
```